Questions about UpHome can concern six kinds of subject: projects, buildings, apartments, controllers, heating zones and meters. Instructions for answering them through the UpHome Control connector, together with instructions for getting that connector connected, are kept in a single skill. Its name is "control", and it is included in UpHome Control, the read-only plugin in the Claude marketplace for UpHome customers in the European Union.